Two services at a developer-tools company read the same customer record from Anthropic. One shows where the customer stands in Anthropic's programs. The other shows a differently named field and nothing about those standings. Kwame, the backend developer on call, suspects a bug.

The difference comes from the request headers. A Claude API `UserProfile` object, the record that `POST /v1/user_profiles` creates for an end customer, reports the profile's standing in each Anthropic program in its `programs` field. That field has `cyber` for the Cyber Verification Program and `efs` for Enterprise Frontier Safeguards.

`programs` is present when the request sends no user-profiles beta header. Under `user-profiles-2026-09-04` and earlier beta headers it is absent, and the response serves `trust_grants` instead. To read `programs.cyber` or `programs.efs`, Kwame removes the user-profiles beta header from the second service's requests.